**`--beta` in the `ant` CLI**

`--beta` is the `ant` CLI option that sends `self-hosted-files-2026-12-09` to a self-hosted Claude Managed Agents server, whose Files API is in preview and returns `400` for file requests without that beta. Session commands need a second value as well, so they carry both options:

```bash
--beta self-hosted-files-2026-12-09 --beta managed-agents-2026-04-01
```

Use the files beta only against your own server. The hosted service refuses it.